**Q: A reviewer blocked my PR, saying any changed request parameter invalidates Claude's earlier thinking blocks. I only lower `effort` and `max_tokens` on later turns. Who's right?**

On the thinking blocks, you are. Some Claude models run a preserved-thinking check that ties each thinking block to its conversation, and edits to `system`, `tools` or earlier messages fail it. Four things sit outside that check: `cache_control` markers, `effort`, `max_tokens` and `tool_choice`. Changing them does not fail it.

Your reviewer still has a point about cost, because the prompt cache follows different rules. Treat a change to top-level `effort` between Claude API requests as starting the cache over, and treat a change to `thinking` the same way. Your lower `effort` passes the check, but budget for a cache restart.